**Since we put the Agent Proxy in front of our runners, `gh pr` commands fail in Claude Code sessions. Did I misconfigure something?**

The failure is a known limit rather than a setup mistake. The self-hosted Agent Proxy, in public beta, doesn't carry GitHub's GraphQL API, and the `gh pr` commands depend on GraphQL. Git over SSH doesn't work through the proxy either.

For Claude to open pull requests, sessions need GitHub's REST API. On runners without Anthropic-managed git, that means adding two credentials, using a GitHub token without admin rights, to a bundle that applies to those sessions: a Bearer credential for `api.github.com` for REST calls and a Basic credential for `github.com` for branch pushes.